`/write-query`, a skill in Anthropic's Data Analyst plugin, lists four readability rules for the SQL that Claude produces. Comments should explain the "why" for non-obvious logic. Indentation and formatting should be consistent. Tables should be aliased with meaningful short names, not just `a`, `b`, `c`. Each major clause of the query belongs on its own line.